# How to turn on organization discovery for a Claude Team or Enterprise organization

Organization discovery lets people who sign up for Claude with a work email address find and join your organization. These steps require the Admin, Owner or Primary Owner role.

**Check single sign-on first.** Discovery does not apply to an organization that uses single sign-on (SSO). Such an organization keeps its existing provisioning settings unchanged, including any just-in-time provisioning. SSO must be turned off before discovery can be enabled.

**Know the default.** A new Team plan organization has discoverability on by default, and the option is pre-selected during plan onboarding. A new Enterprise plan organization starts with it off. Existing organizations also start with it off, and their admins can enable it at any time.

**Enable it:**

1. Log in as an Admin, Owner or Primary Owner.
2. Open Organization settings > Organization and access. The organization's domains are listed at the top of the page.
3. Locate the domain that users should search for and click its toggle under Discoverable.
4. Under User provisioning, find New member approval and choose "Approve automatically" or "Require admin approval."

**Add further domains if needed.** The organization owner's domain is placed on the Domains list automatically. To let people from another email domain discover and join the organization:

1. Click "+ Add domain" under Domains on the Organization and access page.
2. Verify the domain.
3. Toggle Discoverable on for it.

Two kinds of domain are excluded from the allowed list: personal email domains such as Gmail, and .edu domains.